Walt, a systems administrator at a design agency, switched off outside browsing in Claude Desktop and assumed Claude was now kept off websites everywhere. Then he watched a designer use Claude on a live site from inside Chrome.

The two managed settings for Desktop's built-in browser, `browserExternalPageTools` and `disableBrowserExternalNavigation`, restrict the Code tab's Browser pane and the same browser in Cowork and chat. The Claude in Chrome extension, which shares the user's browser login state, stays on when either key is set.

To restrict the extension, Walt needs the [Claude in Chrome admin controls](https://support.claude.com/en/articles/13065128-claude-in-chrome-admin-controls). The site allowlist and blocklist configured for the extension are also respected automatically by Desktop's Browser pane.